For questions about Paytm orders, Claude has three tools to draw on: `fetch_all_orders`, `fetch_order_status` and `fetch_order_by_transaction_id`. When the question concerns payment links instead, the two relevant tools are `fetch_payment_links` and `fetch_transactions_by_link_id`. Both groups belong to Paytm Payment Gateway, a listing on the Claude marketplace that works with a user's Paytm merchant account.